**`CLAUDE_CODE_ENABLE_PROMPT_SUGGESTION=true`**

Setting the environment variable `CLAUDE_CODE_ENABLE_PROMPT_SUGGESTION` to `true` changes how Claude Code treats prompt suggestions, the grayed-out predictions in the prompt input, near a usage limit. Claude Code normally pauses suggestions while the account is close to or at its usage limit. With the value `true`, that pause does not apply until the limit is actually reached.

```bash
export CLAUDE_CODE_ENABLE_PROMPT_SUGGESTION=true
claude
```